**Questions and answers: how Claude Code is changing marketing roles at Anthropic**

These answers draw on Anthropic's January 26, 2026 article about its Growth Marketing team, an entry in the "How Anthropic uses Claude" series that profiles growth marketer Austin Lau.

*What did Lau depend on others for before Claude Code?*
For most of his career he assumed some tasks were out of reach. An engineer had to be asked whenever he needed a tracking pixel installed, and a custom workflow required a ticket filed with support.

*How did people respond to the workflows he built?*
Lau built a Figma plugin that generates ad creative variations and a Google Ads copy workflow. He had demoed his workflows to both colleagues and customers, and Anthropic reported one shared reaction: "why haven't we done this?"

*Where does Lau think growth marketing is heading?*
He sees the role evolving rapidly and says it is going the way of "almost like a product manager." His reason is that growth marketers can now build products that help them achieve their targets, in addition to executing campaigns.

*Did Anthropic's product marketers use Claude too?*
Yes. Anthropic reported that its Product Marketing team created launch briefs using Skills and Projects, and that this saved 5-10 hours per launch.

*What did Anthropic say other teams could gain?*
The company described a developing opportunity. Teams that adopt tools like Claude Code, it argued, can put less of their time into repetitive execution and more of it into the things that matter to their job.